Gates 1 and 2 of the three adoption gates in an eval-driven Claude cost-reduction search both depend on thresholds that are registered before any run. Gate 1, the quality band, is a named range around the score of the incumbent configuration, and the candidate's held-out score has to fall inside it. Gate 2, the cost margin, is the amount beyond which the candidate must be strictly cheaper. Cost for that comparison is measured on the stated pricing basis, meaning the declared price sheet and whether figures are cache-adjusted, promotional or standard.